**`network.refuseOpaqueTunnels` in srt**

`network.refuseOpaqueTunnels` makes the proxy of the Anthropic Sandbox Runtime (srt) refuse every tunnel that the `filterRequest` callback cannot see into. That means an HTTP CONNECT that would not be TLS-terminated, an HTTP CONNECT that carries no TLS, and every SOCKS CONNECT. Each refusal is recorded as a violation. With this option, serving HTTPS at all requires `tlsTerminate`, and SSH carried over CONNECT (such as through `GIT_SSH_COMMAND`) no longer passes through the proxy.